A grant-application assistant needs to attach PDFs to funders' web forms. Its browser is reached at a DevTools URL on another machine. The developer expects the SDK to warn him if attachments are unsafe in that arrangement.

No warning will come, because the browser toolset in the Claude Python and TypeScript SDKs (beta) can't tell that a browser is remote, meaning it shares no filesystem with the SDK's process. The decision is his. The `file_upload` member should stay off unless his driver verifies upload paths at the place the browser runs, through a `BetaFilePolicy` of its own. Such a policy vets the paths and document IDs of each upload, and it also decides whether Claude gets to see a download's path.

Downloads need a matching decision. He should make the remote browser refuse them, unless the browser's own host has been set up to confine downloads.